Finding that a cheaper Claude tier passes an eval leaves open whether a still cheaper tier would pass as well. One measured migration on an ordinary-workload eval settled on its lower-tier winner without ever testing the next tier further down. A replay of that migration does raise the question, because each pass sends the search one tier lower, limited to configurations projected to undercut the current best cost. That behavior is the step down on pass in the model × effort cost walk.